**How to go from a solo Claude Console account to machine identities with the Admin API**

The Admin API manages a Claude Platform organization's members, workspaces, invites and API keys from code. These steps take an individual developer to the point where workloads have their own identities.

1. **Get an organization.** An individual Claude Console account can't create an Admin API key. Set up an organization first at `platform.claude.com/settings/organization`. The API serves Claude Console and Claude Enterprise organizations, and the claude.ai Team plan has no access to it. The remaining steps assume a Console organization.

2. **Confirm where your credential points.** `/v1/organizations/me` answers with the organization that owns the credential, as JSON with `id`, `type` (`"organization"`) and `name`. With the Python SDK:

```python
client = anthropic.Anthropic()

organization = client.organization.retrieve()
print(organization.id, organization.name)
```

3. **Switch to an `org:admin` access token.** An Admin API key was enough for step 2, but the endpoints in steps 4 to 6 accept only an access token with the `org:admin` scope. A user needs the admin role to obtain one.

4. **Create a service account.** This is a non-human identity with an ID of the form `svac_...`. Service account keys act as it, and so do Workload Identity Federation (WIF) tokens.

5. **Register a federation issuer.** An issuer (`fdis_...`) is an OIDC identity provider whose tokens you allow to assert workload identity for the organization.

6. **Add a federation rule.** A rule (`fdrl_...`) maps tokens from an issuer to service accounts and scopes.

Steps 5 and 6 belong to WIF. Step 4 also matters without federation, because a service account key needs a service account to act as.